**A shell command that launches a Claude Code run on a production error**

Tobias maintains a small web shop alone. When an error alert lands, he opens his laptop, starts Claude Code, and pastes in the message. He would like a script to do this for him.

A Claude Code cloud scheduled task (formerly a routine, in research preview on Pro, Max, Ultra, Team, and Enterprise plans) with an API trigger runs in the cloud and starts with one request:

```bash
curl -X POST https://api.anthropic.com/v1/claude_code/routines/trig_01ABCDEFGHJKLMNOPQRSTUVW/fire \
  -H "Authorization: Bearer sk-ant-oat01-xxxxx" \
  -H "anthropic-beta: experimental-cc-routine-2026-04-01" \
  -H "anthropic-version: 2023-06-01" \
  -H "Content-Type: application/json" \
  -d '{"text": "Sentry alert SEN-4521 fired in prod. Stack trace attached."}'
```

The task ID and token here are placeholders. Tobias replaces them with the URL and token he copied when adding the API trigger, or the call fails with `401`. His saved prompt must also reference the `routine-fire-payload` block, which wraps `text`, for the task to act on the alert.